**Decision guide: troubleshoot an EFS customer, or take them off the program?**

Support tickets at a company that serves customers through Enterprise Frontier Safeguards (EFS) can point toward a repair or toward ending EFS for that customer. The branches below separate the two.

**Does `programs.efs.status` on the customer's user profile read `rejected`?** Move the customer's traffic off EFS. Anthropic can withdraw a customer's approval and then refuse their requests in a workspace with EFS on. Moving traffic is also one of the ways a platform ends EFS for a customer. If the customer gets zero data retention (ZDR) instead of EFS, apply the rules for stopping ZDR here.

**Have you decided to stop serving this customer with EFS?** Two further actions are available alongside moving traffic. You can remove the customer's eligibility mark, or you can delete their user profile.

**Is `programs.efs` empty (`null`; `None` in Python and Rust, `nil` in Ruby, `Optional.empty()` in Java)?** Check whether your team removed the eligibility mark. If it did, the empty value is expected. If it did not, handle it as the case where a customer has no status.

**Did the customer drop off the newest eligibility list?** That alone is no reason to end EFS. A customer who was eligible when you first served them with EFS stays eligible unless Anthropic tells you otherwise.

**Was a change refused, is a control missing, or did an error code come back?** Those three kinds of problem fall under troubleshooting for EFS platforms. Read error codes in context: a 404 when retrieving the profile named by a status change event means the user profile was deleted, while a 403 or 404 when registering a webhook endpoint calls for the webhook registration fixes.